**Isolating work and keeping large results out of the window**

Summarizing a conversation (compaction), dropping old tool output (tool-result clearing) and writing external notes (memory) are not the only options for controlling what a Claude agent holds in context. A developer may want some work to happen in a separate context of its own, and the lever for that is subagents. A developer may instead want large results never to enter the context window at all, and the lever for that is programmatic tool calling.